A tutoring company runs long study sessions on several Claude models and wants old parts of each conversation summarized automatically. Before changing any code, the developer needs to know which of those models can do it.

The Claude API feature is compaction, which summarizes earlier context server-side when input tokens reach a trigger that defaults to 150K. It is in beta and limited to certain models: Fable / Mythos 5/5.1/5.2, Opus 4.6+, and Sonnet 4.6+. The plus sign covers that version and later ones, so `claude-opus-5-6` qualifies. Opus and Sonnet versions earlier than 4.6 fall outside the supported set.

Long sessions should be routed to a supported model. With the TypeScript SDK, those requests use `client.beta.messages.create`, pass `betas: ["compact-2026-01-12"]`, and set `context_management: { edits: [{ type: "compact_20260112" }] }`.